Kwame's script launches a Kubernetes Job for each waiting Claude Code session and hands the Job the path of a credential file. The new runner cannot register with it.

In Claude Code self-hosted environments (public beta on Team and Enterprise plans), the orchestrator gives the `spawn-runner` hook a work order, a signed JWT that the new runner registers with in place of the environment secret. It arrives in a temp file whose path is `CLAUDE_RUNNER_WORK_ORDER_FILE`, and the orchestrator deletes that file after the hook exits.

The hook therefore has to copy the JWT itself into the workload, for example as a Kubernetes Secret on the spawned Job, and it must not log the contents. The runner can then use the JWT in either of two ways: `--environment-secret-file` pointed at a file containing it, or `SELF_HOSTED_RUNNER_ENVIRONMENT_SECRET` set to its value.